The default effort level on the Claude Platform depends on the model. Effort is a setting that trades cost for intelligence, with levels such as `low`, `medium`, `high` and `xhigh`. Among the models Anthropic measured on its internal agentic-coding benchmark of 370 repository tasks, Claude Opus 5.5 defaults to `medium`. Claude Sonnet 5.5 and Claude Fable 5.1 both default to `high`, and Claude Fable 5.2 defaults to `high` on the Messages API.